**Worked example: the life of a telemetry destination in the Anthropic TypeScript SDK**

An administrator wants to create a telemetry destination for the organization, test it, attach a workspace and later take everything down. The Anthropic TypeScript SDK covers each step under `client.organization.telemetryDestinations`. In the code, `{ ...params }` is the parameter object for that request.

```ts
const destinations = client.organization.telemetryDestinations;

await destinations.create({ ...params });                         // TelemetryDestination
await destinations.test(destinationID);                           // TelemetryDestinationTestResponse
await destinations.workspaces.add(workspaceID, { ...params });    // TelemetryDestinationWorkspace
await destinations.workspaces.list(destinationID, { ...params }); // TelemetryDestinationWorkspacesPageCursor

await destinations.workspaces.remove(workspaceID, { ...params }); // DeletedTelemetryDestinationWorkspace
await destinations.delete(destinationID);                         // DeletedTelemetryDestination
```

The first call posts to /v1/organizations/telemetry_destinations. The test is a POST to /v1/organizations/telemetry_destinations/{destination_id}/test and takes only the destination ID. If the administrator then wants a change, `update(destinationID, { ...params })` posts to /v1/organizations/telemetry_destinations/{destination_id}, and `retrieve(destinationID)` reads that path with GET. Both return a `TelemetryDestination`, like `create`.

The workspace calls differ in their first argument. `add` and `remove` take the workspace ID, not the destination ID, and use POST and DELETE on /v1/organizations/telemetry_destinations/{destination_id}/workspaces/{workspace_id}. `workspaces.list` takes the destination ID and calls GET /v1/organizations/telemetry_destinations/{destination_id}/workspaces.

For the final step, `delete(destinationID)` sends DELETE /v1/organizations/telemetry_destinations/{destination_id}. The administrator can see the organization's destinations afterward with `destinations.list({ ...params })`, which returns a `TelemetryDestinationsPageCursor` from GET /v1/organizations/telemetry_destinations.